To check whether a subscription price covers its costs, the founder of a résumé-polishing service multiplies token counts by rates typed into a config file. The arithmetic is tedious and easy to get wrong.

Claude Managed Agents reports a money figure on each session. The field `usage.list_cost` gives cumulative consumption priced at public list rates, in the shape `{amount, currency}`. The `amount` is an integer written as a string, in minor units (cents), so "500" means $5, not $500. Convert it before display, as in this TypeScript:

```ts
const { amount, currency } = session.usage.list_cost;
console.log((Number(amount) / 100).toFixed(2), currency); // "500" -> 5.00
```

Because the value is cumulative, a later reading of the same session already includes the earlier one, so successive readings should not be added together.